The Claude Code Level 1 workshop, according to Anthropic, sends attendees away with several concrete results. They have a ticket taken from first read to a reviewed pull request with Claude Code, plus a CLAUDE.md and a skill that they wrote themselves. They also have a review subagent and a hook that blocks a bad push. Finally, they know the first thing to run on their own repo right after the session and have a clear path to Level 2.